Accounts in Claude Enterprise that were provisioned outside the identity provider are a risk that an identity governance integration can flag, with the remediation sent to a human for approval. The same integration maps everyone who has access, together with their roles, groups, and connectors, using data from the Claude Compliance API. This work is done by Alex, the AI digital employee from Twine Security, which is connected using the Twine Security setup guide.